Devon leads a data team whose Slack channel has many voices. One analyst once told Claude to remember that summaries should be long and detailed, and Devon wants short ones to be the rule no matter what anyone asks Claude to remember.

In Claude Tag, Claude in Slack, what people say and ask Claude to remember becomes channel memory, and anyone in the channel can write to it. Channel instructions, the standing guidance entered on the channel's Configure page, outrank channel memory. So Devon opens that page through the **Configure** link under a Claude reply, puts the short-summary rule in the **Channel instructions** field, and saves it. Members can do this unless an admin has restricted editing.

His rule does not replace what admins have written. Channel instructions sit alongside any instructions an admin has set for the workspace or organization.